**Q: My build servers have locked-down egress and are dual-stack. Which CIDRs let them call the Claude API, including over IPv6?**

Permit outgoing connections to what Anthropic calls its inbound addresses, the ones your network connects to:

```text
160.79.104.0/23
153.61.224.0/22
2607:6bc0::/48
```

The first two are IPv4 and the third is IPv6. The same set is used to reach Claude Console and claude.ai, Team and Enterprise plans included, although those two sites also load resources from other hosts that the ranges don't cover. One exception matters for API traffic: on Claude Platform on AWS or Claude Models on Google Cloud (Anthropic managed), these addresses don't apply to your API requests, which go to the cloud provider's endpoint.